**Q: Is there a way to score whether my project plan is too rigid? I heard the bio-research plugin has a cutoff.**

Phase 6 of the Parameter Fixation Strategy reference in Anthropic's bio-research plugin provides a Parameter Flexibility Matrix. It has six rows: system, question, tool, application, timeline and resources. For each row you record whether the parameter is currently fixed or floating, whether it should be fixed or floating, and whether it could float if a problem arises, answered Yes, No or Maybe.

The flexibility score is the count of Yes and Maybe answers. The cutoff is 3: the reference's risk assessment reads "If <3 can float, you're brittle". A final prompt on pivot potential asks which parameters provide escape routes.